**The Share button in a Claude project**

"Share" sits to the right of the project name in an open Claude project and is how Team and Enterprise (Claude for Work) users give others access. After clicking it, add individual members by name or email, or paste a list of email addresses for bulk sharing. Those members receive an email notification and find the project in their "Shared with you" tab. The alternative is sharing with "Everyone at [your organization]," which makes the project discoverable in the "Organization" tab.